A security scanner's worker process finished its dependency audit two minutes ago, but the app hasn't yet passed the findings to Claude Mythos 5.1. The developer marks the job complete in the database and wonders whether the conversation agrees.

It doesn't yet. With async tools on the Messages API, an async call is one whose first result, sent in the `user` message right after the call, is a running result: a `tool_result` block with `status: "running"`. The call counts as running until its final result, a `tool_result` block without that status, is in `messages`. The worker's own state doesn't matter, because the API reads a call's state only from the conversation. The audit call ends once the app adds the findings to `messages` as the final result.